**Q: What should I have ready before I open a new matter in the regulatory-legal plugin? I'd like to know what it's going to ask.**

`/regulatory-legal:matter-workspace new <slug>`, in Anthropic's claude-for-legal repository, runs an intake interview with seven items:

1. The client, meaning the party represented, or the internal business unit if in-house.
2. The counterparty, which may be more than one.
3. The matter type.
4. The confidentiality level.
5. Key facts in 2–5 sentences: what the matter is about, who the stakeholders are and what is at stake.
6. Matter-specific overrides to the practice playbook, for example "client requires 24-month LoL cap not 12".
7. The slugs, or short names, of any related matters.